Per-request cost on Claude Haiku 5.5 fell steeply once and then barely moved: $0.00605 USD, then $0.00181 USD, then $0.00166 USD. Anthropic measured that sequence on October 21, 2026, over the stretch of each session running from the request after the first compaction to the last compaction. The variable was the trigger for compaction at a token threshold on the Messages API, the prompt size that starts a conversation summary, set in turn to 150,000 tokens (the default), 90,000, and 50,000, the minimum the trigger accepts.